`{"type": "file", "file_id": ...}` is the image source that refers Claude to a Files API upload. In the Python SDK, step one opens the image in binary mode and passes it to `client.files.upload`. Step two puts the result's `.id` into the image block's source in `client.messages.create`. The type is the string `"file"`. This source is unavailable on Amazon Bedrock and Claude Models on Google Cloud (Google managed).

```python
import anthropic

client = anthropic.Anthropic()

with open("vision-example.jpg", "rb") as f:
    file_upload = client.files.upload(file=("vision-example.jpg", f, "image/jpeg"))

message = client.messages.create(
    model="claude-opus-5-6",
    max_tokens=1024,
    messages=[
        {
            "role": "user",
            "content": [
                {"type": "image", "source": {"type": "file", "file_id": file_upload.id}},
                {"type": "text", "text": "Describe this image."},
            ],
        }
    ],
)
print(message.content)
```